**Anthropic's Qualified Health case study: the Texas care gap**

Anthropic's case study on Qualified Health and the University of Texas System gives an estimate of unmet need in Texas. It says that an estimated 4–6 million patients in the state qualify for evidence-based interventions each year and never get identified. The results it names are preventable deaths, avoidable complications and growing strain on the healthcare system. The case study adds that almost every county in Texas experiences some critical physician shortage.